Two developers merge their branches of a Ruby hiking-trail guide and find that their Claude API calls look different. One named the model and the speaker one way, the other another way, and each assumes that a colleague's version needs fixing.

Both styles are valid in the Anthropic Ruby SDK. The `model` argument accepts a constant such as `Anthropic::Model::CLAUDE_OPUS_5_6` or a symbol such as `:"claude-opus-5-6"`. A message's `role`, which says who is speaking, can be the string `"user"` or the symbol `:user`. Neither branch has to change, and the team can choose one form for consistency.

```ruby
anthropic = Anthropic::Client.new

anthropic.messages.create(
  max_tokens: 1024,
  messages: [{role: "user", content: "Describe a ridge walk."}],
  model: Anthropic::Model::CLAUDE_OPUS_5_6
)

anthropic.messages.create(
  max_tokens: 1024,
  messages: [{role: :user, content: "Describe a ridge walk."}],
  model: :"claude-opus-5-6"
)
```